Anthropic's Claude Cowork product guide makes two recommendations for recurring reports such as a weekly engineering update. One is to build the report template once and reuse it every week. The other is to use scheduled tasks so that Claude Cowork starts the draft automatically; the guide's example has it begin every Friday morning, so the draft is waiting for the user.